**Credential-provisioning modes compared**

A credential-provisioning mode determines who handles the tunnel token and the certificate authority (CA) certificate for an MCP tunnel (research preview on Claude Platform).

- **Programmatic access**, the recommended mode: the tunnel stack running in your network fetches the token and generates and registers the CA automatically.
- **Manual**, also fully supported: you get the token, generate and register the CA, and give the stack the token and server certificate as secrets.